No flag or status announces that a server tool call (one the API runs, like web search) is still pending in a Claude Messages API `tool_use` response. The only clue is an absence: the call appears with no result block. A call that has run is matched by a result such as `web_search_tool_result`, whose `tool_use_id` field repeats the call's `id`. Waiting calls have the block type `server_tool_use` or `mcp_tool_use`. Programmatic tool calling is different, because there the unanswered `code_execution` block is already running and paused.